The Managed Agents API is the API through which webhooks are supported on Claude Platform. Webhooks are notifications of major events, for example `session.status_terminated` or `memory_store.created`, sent to an endpoint that the developer registers. Support covers two platforms, the Claude API and Claude Platform on AWS. The terms are identical on each: the status is beta, and all models are included.